The Claude Code Analytics API belongs to the Admin API, so calls to it require Admin API credentials. The accepted options are a Console Admin API key, an access token carrying the `org:admin` scope, or a personal or service account key scoped to the organization. When a personal key is used, it has the permissions of its user; a service account key has those of its service account.